Play-by-play logs for an esports coaching app are huge, and the custom tool that fetches them is meant for scripts that crunch the numbers. The developer's workaround is a capitalized line in the prompt that says to use the tool only from code.

The Claude API has a setting for this as part of programmatic tool calling. Leaving `"direct"` out of the tool's `allowed_callers` array guides Claude to call the tool only from within code execution:

```json
"allowed_callers": ["code_execution_20260120"]
```

That value permits code running inside a `code_execution_20260120` or later sandbox. Dropping the whole property would not have the same effect, because the default is `"direct"`. To see what happened, the app can read the `caller` field on the response's `tool_use` block, which identifies the caller that called the tool. A user-defined tool configured this way can't also set `strict: true`.